The result-reading turn in Claude Managed Agents (beta) is the turn in which an agent reads what a workflow run returned, a workflow run being one execution of a multi-agent program that the agent wrote. Two things can begin in it. The agent can start another run, so look for open runs again before treating the work as done. If you defined an outcome, its evaluation can also start in this turn. Evaluation never starts while a run is open, whether the run is running or idle.